**`advisor_tool_result` blocks without the tool present**

`advisor_tool_result` blocks, which record earlier consultations of the Claude API's beta advisor tool, may stay in `messages` on a turn whose `tools` no longer lists the advisor. They raise no error provided the `advisor-tool-2026-03-01` beta header is still sent, and the model cannot call the advisor on that turn. The removal itself can still fail with a 400 in two cases: when an advisor call is pending, and when the edit to `tools` invalidates thinking blocks already in the history.